When a Claude API call made from a shell script fails, the script may want only the error's message. Anthropic's `ant` CLI lets errors be shaped the same way that successful responses are, by naming the field to pull out. The field path is `error.message`, and the flag that accepts it is `--transform-error`, shown here on a Managed Agents (beta) lookup with an invalid agent ID:

```sh
ant beta:agents retrieve --agent-id bogus --transform-error error.message -r
```